**Copy Edit: Help Text for an Internal Compliance API Transcript Viewer**

A team drafted help text for a tool that displays Claude Enterprise session transcripts retrieved through the Compliance API. Five sentences need rewriting.

**Draft:** "Deleted items can be restored from here."
**Revised:** "Deleted items cannot be restored. That covers deleted remote (cloud) sessions, chat content that users delete in claude.ai, content hard-deleted through the Compliance API, and content removed by the retention policy. Export what you need beforehand."

**Draft:** "Removing a scheduled task leaves its history intact."
**Revised:** "Removing a Cowork or Claude Code cloud scheduled task deletes the sessions started by its runs. The Activity Feed logs no creation, edit, or deletion of these tasks, and no Compliance API endpoint lists them."

**Draft:** "A local transcript shows everything that happened on the machine."
**Revised:** "A local session is captured as its requests reach the Claude API, so on-device activity that never reaches the API is absent. No transcript, local or remote, contains thinking blocks or tool definitions."

**Draft:** "A 503 means the session is gone."
**Revised:** "With customer-managed encryption keys, local transcripts arrive as usual. While the key is unusable, the messages endpoint returns 503 Service Unavailable in place of content, and the session's metadata is still listed."

**Draft:** "Coverage is identical for all organizations."
**Revised:** "Sessions for which zero data retention is in effect do not appear. Organizations with HIPAA readiness enabled get local session data for Cowork and Claude Code alone, and it is stored for 30 days."